Dispatchers at a moving company want the job sheet to close when the planning agent is finished, but to stay open while the agent waits for a yes or no on booking a second truck. To the developer, both moments look like the same pause.

In Claude Managed Agents both arrive as `session.status_idle`, and the stop reason separates them. The value `requires_action` means the session is waiting on the client, so the TypeScript code keeps streaming. Any other `event.stop_reason.type` ends the turn.

```typescript
const stream = await client.beta.sessions.events.stream(session.id);

loop: for await (const event of stream) {
  switch (event.type) {
    case "session.status_idle":
      if (event.stop_reason.type !== "requires_action") break loop;
      break;
    case "session.status_terminated":
      break loop;
  }
}
```

The `loop:` label sits on the `for await` statement, so `break loop` leaves the stream entirely, while the bare `break` leaves only the `switch`.